**`.claude/settings.json` and `managed-settings.json` in self-hosted sessions**

`.claude/settings.json`, when committed to a repository, supplies project settings to Claude Code sessions in self-hosted environments (public beta on Team and Enterprise plans). Outside a project thread, it layers on top of the user-level baseline that the runner seeds from the host's `~/.claude/`. In a session with several repositories, at most one repository's file takes effect. `managed-settings.json` supplies managed settings, and sessions read it from the standard system path in the runner image.